Copying content from a received advisor message into an outgoing event can fail in Claude Managed Agents (beta). When the advisor, the model consulted by the session's primary thread, hides its advice from clients, the content is a `redacted` block, and any client-sent event that contains one gets a 400 response. Looking for the advisor's reasoning as a substitute does not help either, because no advisor model's thinking is ever exposed in Managed Agents.